**Q: If Claude leaves a questionable bill out of a payment run, how would I find out?**

The ap-processor skill in Anthropic's Small Business plugin tells Claude never to drop a held bill silently. Claude is to list each held bill with its reason and say whether the bills are late and which need the vendor. The skill's bad example presents a clean run of 11 bills and says nothing about the 3 that were held. Its good example reads:

```
Held 3: Johnstone (billed 12, received 8), Grainger (no receiving record),
Watsco (total unreadable). None of these are late yet. Two need the vendor.
```

The reasoning given is that a bill held back for a good reason still has a vendor waiting on it, and silence turns a careful exclusion into a late payment.